**Claude Fable 5.1's chain of thinking blocks across a round trip**

Claude Fable 5.1's chain of `thinking` blocks is unaffected when a turn in between came from another model. In a round trip (Claude Fable 5.1, then an older model, then Claude Fable 5.1 again), the Claude API lets Claude Fable 5.1 read everything on return: blocks from before the switch, the older model's own block, and blocks created after coming back. The condition is that the client keeps the history intact. Sent to the older model, that same history loses exactly the Claude Fable 5.1 blocks and keeps the older model's own.